**First week with the Anthropic Python SDK. With the message thread helper, how do I send a turn and print what Claude says?**

Set the helper up once with ordinary Messages request fields, then call `send` for each turn. The setup call makes no request. The first `send` creates the thread and later ones continue it, with the beta header for message threads added automatically.

```python
import anthropic

client = anthropic.Anthropic()
thread = client.beta.messages.thread(
    model="claude-opus-5-6",
    max_tokens=1024,
    system="You are a cooking assistant.",
)

thread.send({"role": "user", "content": "I have leeks and eggs."})
reply = thread.send({"role": "user", "content": "Something under 20 minutes?"})

for block in reply.content:
    if block.type == "text":
        print(block.text)
```

Each `send` returns a message. Loop over its `content` and read the blocks whose type is `text`.